**Q: As admin of a third-party Claude Desktop deployment, can I let Claude do more than read in Microsoft 365, like sending mail?**

Yes, by granting write scopes, the permissions that allow sending or changing things. Claude Desktop v1.19367.0 (2026-07-07) let administrators of third-party (3P) deployments grant Microsoft 365 write scopes through managed configuration. The release listed these:

- send mail
- edit calendars and files
- send Teams chat
- mailbox settings

The grant is an administrator's action, and managed configuration is where it is made. Sending mail is the first scope on that list, so your example is covered.